**Do I turn on a Claude beta with a header on Bedrock?**

*I figured betas were always enabled through an HTTP header, so that's my plan for Amazon Bedrock's `bedrock-runtime` endpoint too.*

That plan doesn't match how InvokeModel works. InvokeModel, the AWS API for invoking a model on `bedrock-runtime`, looks for beta names in an array called `anthropic_beta` inside the request body. It doesn't read them from a header.

This applies to Anthropic's own tools as well, because both the Anthropic SDK and the `ant` command-line tool call InvokeModel on this endpoint. If you write the body by hand, add the array to the JSON. This fragment names the compaction beta:

```json
{
  "anthropic_beta": ["compact-2026-09-04"]
}
```

The rest of the body, including the beta's own parameter, goes alongside it. With the Python SDK, you pass `betas` to `client.beta.messages.create` and the SDK places the value in the body.